**Saw `injection_location` on a vault credential in Claude Managed Agents. What does it control?**

It decides where a credential's value gets placed in the requests your agent sends out. The setting was added to Claude Managed Agents vaults on June 30, 2026, and it applied to environment variable credentials. The value was substituted at egress, meaning as the agent's outbound request leaves, and `injection_location` chose the destination: the request headers, the request body, or both. Pick according to where the receiving service looks for the secret. An API that reads a token from a header needs header substitution, one that reads it from the payload needs body substitution, and one that wants it in each place needs both.